A "file §8 now" trigger tells an attorney the deadline for a §8 trademark declaration and what to bring, and the filing stays with the attorney or foreign associate. The records behind such triggers arrive from assignment recordals, from clearance skills once a mark is adopted and a filing is queued, and from prosecution skills once an application is filed or a mark clears. The tool between those handoffs, which does not file anything, is `/ip-legal:portfolio`, the portfolio skill of the ip-legal plugin in Anthropic's claude-for-legal repository.